A brewery takes tour questions through two bots on Claude Opus 5.6: a Python one on its website and a TypeScript one in its mobile backend. Both should keep chatting if the API declines to store the conversation, and the developer is about to paste one option name into both codebases.

The option is `continue_unthreaded`, chosen when the SDK helper for message threads (beta, server-held conversations on the Messages API) is created. After a `thread_unsupported_request` error, it makes the helper send that turn and every later one without `thread`. The value is the same in both languages, but the key is spelled differently:

```python
thread = client.beta.messages.thread(
    model="claude-opus-5-6",
    max_tokens=16000,
    unsupported_request_behavior="continue_unthreaded",
)
```

```typescript
const thread = client.beta.messages.thread({
  model: "claude-opus-5-6",
  max_tokens: 16000,
  unsupportedRequestBehavior: "continue_unthreaded",
});
```

The helper needs Python `anthropic` 2.2.0 or TypeScript `@anthropic-ai/sdk` 1.2.0, or later.